Some problems can wait for a periodic check, with no need to pull an engineer away the moment they appear. For that class of issue, certain teams at Carvana, the online car retailer, arranged for their pipelines and feature flags to be examined once an hour, with any problem identified and the appropriate follow-up started. According to Anthropic's case study of Carvana, the tool scheduled to do this is Claude Tag, an AI agent that works in Slack.